Cutting off a vendor's access, disabling a feature and running a service in degraded mode are examples of emergency switches worth building and testing ahead of time. Two other practices add room to maneuver. Code-defined infrastructure built from known-good images allows a suspect host to be replaced rather than cleaned, after investigative evidence is captured. Short-lived credentials with automated rotation allow fast rotation, though signing keys, CA roots and third-party-held secrets require their own plans. Anthropic's Michael Moore gathers these in December 2026 under the claim that flexibility matters as much as hardening.